**Q: Which comparisons can a HubSpot CRM search filter make? I need a range, a whole-word match and dates.**

All three are supported in `POST /crm/v3/objects/{type}/search`. The hubspot-api skill's reference in Anthropic's claude-tag-plugins repository lists these filter operators: `EQ`, `NEQ`, `LT`, `LTE`, `GT`, `GTE`, `BETWEEN`, `IN`, `NOT_IN`, `HAS_PROPERTY`, `NOT_HAS_PROPERTY`, `CONTAINS_TOKEN` and `NOT_CONTAINS_TOKEN`. For a range, `BETWEEN` takes `value` plus `highValue`. `CONTAINS_TOKEN` matches whole words and accepts `*` as a prefix or suffix wildcard. `IN` and `NOT_IN` take `values: [...]`, which must be lowercase for string properties or they silently match nothing. Date values are written as ISO-8601 or as epoch milliseconds.